Field technicians use Amara's phone app in basements and on rural roads where the signal comes and goes. The app acts as a Model Context Protocol (MCP) client and starts slow diagnostic jobs on a server. Whenever coverage drops or the phone kills the app, the job's outcome is lost and the technician starts over.

MCP Tasks, the MCP extension for asynchronous long-running operations, fits this setting. When the server creates a task, it returns a task ID, and that ID is a durable handle that survives disconnects. If Amara's app saves the `taskId`, it can come back after a dropped connection or a restart and resume calling `tasks/get` with the same ID to pick up the status and eventually the result. This crash resilience is why MCP Tasks suit mobile clients, intermittent networks and any environment where connections drop.